Marisol sells handmade leather bags online and takes card payments through Stripe. One of her customers has contested a charge, and the case comes with a date by which she has to answer. She works in Claude and wonders whether anything there is built for this job.

The Claude marketplace lists a plugin called ChargebackDesk. Its stated purpose is responding to Stripe chargebacks and disputes before the deadline, which matches her situation: a contested Stripe payment and a limited time to reply. The listing is at claude.com/marketplace/plugins/chargebackdesk.

According to that listing, ChargebackDesk covers seeing each dispute, gathering evidence from the user's own records and reviewing the response. For Marisol, that means looking at the contested charge, collecting what her own records show about the order, and reading the reply. The response itself is sent from ChargebackDesk's website.